# Comparison: S2S OAuth and User OAuth in Zoom

Zoom offers four OAuth flows, as described by the zoom-oauth skill in the partner-built Zoom plugin for Claude, a skill based on Zoom OAuth API v2 (2024+). Two of them serve narrow cases: Device Flow is for devices without browsers, and the Chatbot flow is only for Team Chat bots. The other two, Server-to-Server (S2S) OAuth and User OAuth, are compared here.

| | S2S OAuth | User OAuth |
|---|---|---|
| Purpose | Backend automation on your own account | SaaS apps that users authorize |
| Tokens | A single token for the entire account | Separate tokens per user |
| Recommended storage | Redis (ephemeral) | Database such as MySQL (persistent) |
| Token expiration | 1 hour | 1 hour |

**Where they differ.** The skill pairs each token model with a store. An S2S integration keeps one account-wide token in Redis, while a User OAuth app keeps each user's tokens in a persistent database.

**What they share.** The skill's storage rule is that tokens must be encrypted, with AES-256 as the minimum, and never left in plain text. The one-hour expiration also applies to both, because it applies to every flow.

Expiration is one of three lifecycle topics that the skill blames for 99% of Zoom OAuth issues when developers misunderstand them. The other two are refresh token rotation, where the newly issued refresh token has to be saved, and revocation, which invalidates all tokens.